Before quoting a price, a freelance developer needs to know what he must study to build a shared checklist that every person in a client's Zoom meeting can tick off together. He does not want to read the whole documentation tree first.

The Zoom plugin for Claude, in Anthropic's knowledge-work-plugins repository, answers this in its Collaborative Apps guide, which names two of the plugin's skills. The primary one is zoom-apps-sdk, specifically its Collaborate Mode and App Communication parts. The second is oauth, which covers authentication. The guide writes the order as a skill chain:

```
zoom-apps-sdk (Collaborate + Communication)  -->  oauth (authorization)
```

Following that chain, the developer begins with zoom-apps-sdk for the shared experience among participants and then moves on to oauth for authorization.